# How to trim plugin context cost in Claude Code

An enabled Claude Code plugin can add tokens to your sessions even when you never use it. These steps find the plugins that aren't worth their cost and switch them off.

**1. Find the idle ones.** In a Claude Code session, open the **Installed** tab of the `/plugin` panel and look for the **Not used recently** header. It collects unused plugins that still add startup and context cost, which makes them candidates to disable or uninstall.

**2. Measure a candidate.** From your shell, ask for the details of an installed plugin:

```bash
claude plugin details <name>
```

Read the `Always-on` line first. It gives the number of tokens the plugin adds to every session where it's enabled. The per-component rows tell you which skill or agent contributes most.

**3. Switch it off.** Back on the **Installed** tab, type part of a name or description to filter the list, then press **Space** to disable the selected plugin. Pressing **Space** again enables it, and **Enter** opens its details. A disabled plugin moves under a collapsed header at the bottom of the list unless you favorited it with **f**.

**4. Apply the change.** Close the panel. When it holds pending changes you made, Claude Code runs `/reload-plugins` for you. There is one exception: if the reload would invalidate the prompt cache, Claude Code warns you and leaves the changes pending. To apply them regardless, run:

```text
/reload-plugins --force
```